On Monday, a game developer's render box won't answer Claude Desktop, and he starts wondering whether his password expired. The message tells a different story.

These Claude Desktop messages mean that the computer couldn't open an SSH connection to the remote machine at all: `Host did not respond`, `Host unreachable`, `Host name not found`, `Connection refused`, `Connection timed out`, `Network error`, `SSH handshake failed` and `Host closed the connection`. Some have longer forms, such as `Couldn’t reach <host>`.

The next step depends on the route. If the machine takes more than 30 seconds to respond, or he reaches it through a jump host (an intermediate machine) or a `ProxyCommand` line in `~/.ssh/config`, he handles it as a timeout or jump host failure. Otherwise, or if the message persists after those fixes, he tries the connection with `ssh` in a terminal.